Global, multi-region, and regional are the three endpoint types on Claude Models on Google Cloud (Google managed). Global and multi-region endpoints are offered starting with Claude Sonnet 4.5, Claude Haiku 4.5, and Claude Opus 4.5, and a multi-region endpoint routes dynamically within a geographic area. Regional endpoints are offered for Claude Sonnet 4.6 and earlier models. Relative to global endpoints, the multi-region and regional types each include a 10 percent premium.